"Which of these did we mean to do?" asks the lead of a tabletop role-playing companion running on Claude Sonnet 5.5. Her list shows four places where an ongoing conversation changes between requests.

Claude Sonnet 5.5 has preserved thinking, which ties each `thinking` block to the system prompt, tools and messages before it, so an edit invalidates the thinking blocks that follow. An audit sorts the edits by intent:

- Deliberate: the compaction that long campaigns rely on, and the "new adventure" button, a user-invoked reset that starts a new conversation.
- Accidental: a timestamp in the system prompt that nobody needed, and a dice plugin that lands inline on request 2.

The accidental pair gets removed outright. Deliberate edits move to an append-only form, or are measured and decided on where none exists yet.